**Claude Fable 5 quality for less money**

A workload that was already well served by Claude Fable 5 can often be run more cheaply on Claude Fable 5.1. The newer model improves on its predecessor across effort levels, most of all at the upper ones, so a task that needs the biggest gain belongs at a higher setting. For the rest, lower the effort when evaluations confirm no loss of quality, possibly as far as `low`. The level at which Claude Fable 5.1 is roughly on par with Claude Fable 5, for less cost, is `medium`.